In the Claude API's set of error types, `"permission_error"` is the one paired with HTTP 403. Its common cause is a request that is not allowed for the credential that made it, and it is not retryable. The Python SDK raises `anthropic.PermissionDeniedError` for this status, and the type string can also be checked in a broader handler.

```python
except anthropic.APIStatusError as e:
    if e.type == "permission_error":  # HTTP 403
        ...
```